**Quiz: is this number evidence?**

Each claim comes from an eval-driven cost-reduction search on a Claude API app. Decide whether to accept it, then read the verdict.

**Claim A.** "The config names the cheaper model, so these scores belong to it."
*Not yet.* Serving identity comes from the model id in the API response. The arm (the configuration under test) also needs usage fields confirmed for each case, on an eval surface that reports them.

**Claim B.** "Flaky cases get an automatic second try, and either pass counts."
*Reject.* Auto-retry scoring that passes on either attempt must be disabled. Together with the checks in A, this makes up the wiring receipts, without which a result is not evidence.

**Claim C.** "Our difficulty router saved nothing on the hard-case set, so routing is useless."
*Wrong benchmark.* A difficulty router sends only hard requests to the big model. On a hard subset it sends everything there and adds routing overhead for no return, so the test says nothing about real traffic.

**Claim D.** "A spreadsheet over our full traffic shows that the router saves money."
*Right frame, unproven result.* Router savings exist only on the full distribution, so that is the correct place to price one. They remain paper-only until the predictor that classifies requests has been tested.

**Claim E.** "The winner's score on the test split is our headline."
*Reject if that split picked the winners.* A split whose score selects each round's winner is a selection set, even under the name "test". The headline comes from confirm runs registered in advance, and some shrinkage from train to holdout is expected.